**`ReviewWritesCasesNamingTheKey`, `ReviewReadsCasesAndResponses`, `ReviewListsCasesAndResponses`**

These statements set the review role's access to cases and responses in the Amazon S3 Terraform file for Enterprise Frontier Safeguards (EFS). The first allows `s3:PutObject` on `review-cases/*` with SSE-KMS and the bucket's key. The other two allow `s3:GetObject` and `s3:ListBucket` on `review-cases/*` and `review-responses/*`. Each carries this exclusion:

```hcl
StringNotEquals = { "aws:SourceIdentity" = "anthropic-efs-review-removal" }
```

They apply to any source identity but that one. Nothing in the policy allows writing or deleting under `review-responses/*`. This copy is for review; customers run only the **Connect storage** dialog box's file.